**Looking up details about a file in the Claude API**

A developer who holds a file's ID and wants information describing that file, such as its filename, MIME type or size in bytes, sends a GET request to `/v1/files/{file_id}` on the Claude API. This operation is named Get File Metadata, and it sits with the beta files endpoints of the API reference. The `{file_id}` placeholder is replaced with the ID of the file being looked up.